At an engineering consultancy on Claude Enterprise, the head of IT wants all staff to sign in to Claude, while only the proposals team can hand Claude multi-step jobs and collect finished documents. She has been searching the company login settings for a way to make that distinction.

Login settings can't express it, because two separate controls are involved. Single sign-on (SSO) decides who can log in. Role-based access controls (RBAC) decide which Claude product surfaces a signed-in user can access, and Claude Cowork, the delegation feature she wants to limit, is one of those surfaces.

She therefore uses SSO to let everyone in and RBAC to grant Claude Cowork, by creating a custom role with the Claude Cowork capability and assigning it to the proposals team's group. Users on a built-in role get Claude Cowork whenever it is on org-wide, so the restriction depends on custom roles.